The WebSockets runbook in the Zoom plugin, a partner-built Claude plugin in anthropics/knowledge-work-plugins, follows its token check with two more validation commands. One sends a GET to `https://api.zoom.us/v2/users/me` with the access token as a Bearer credential. The other tails the WebSocket service's app logs with `pm2 logs` while reconnect tests are forced.

```bash
curl -X GET "https://api.zoom.us/v2/users/me" \
  -H "Authorization: Bearer $ZOOM_ACCESS_TOKEN"

pm2 logs your-websocket-service --lines 120
```

The token and API probes are expected to return JSON, and the service logs should show a connect -> receive -> reconnect sequence.